A partner at a consulting firm has sat through AI courses that felt detached from real client work. Before sending staff on further training, he wants to know where the material comes from and what level it aims for.

Anthropic answers both questions for Claude Frontier Academy, its nomination-only training program. It says the Academy is built from its own work deploying Claude inside the world's largest enterprises and the professional services organizations that serve them. On level, Anthropic says the Academy trains people the way Anthropic's own engineers learn, and to the standard of those engineers. The stated purpose is that participants can lead the hardest Claude work and spread those skills across their organizations. For the partner, that means the program is meant to return staff who can both lead difficult Claude projects and pass on what they learned to colleagues.